A nightly Python script at a documentary studio generates subtitle notes and writes whatever comes back straight to disk. It was built for Claude Opus 4.8 and has never considered that a request might be turned down.

Before switching it to Claude Opus 5.6, the developer should add a refusal check. A refusal occurs when Claude Opus 5.6's safety classifiers decline a request, and the Messages API marks it through the response's `stop_reason`. With the Python SDK, the test comes right after the call:

```python
response = client.messages.create(...)

if response.stop_reason == "refusal":
    # Handle refusal appropriately
    pass
```

The studio's own handling replaces `pass`, for example skipping the file write and queueing the clip for an editor. Inside that branch, `stop_details.category` on the response gives the refusal category, which is useful to record.